**`MessageCreateParams::builder()` in the beta Rust SDK**

`MessageCreateParams::builder()` assembles a Messages API request in Anthropic's Rust SDK (beta). Chained calls set the model, the `max_tokens` value and the messages, and `.build()` completes the parameters. Here they target Claude Opus 5.6 and are passed to `client.messages().create(params)`, which is awaited inside a Tokio `main`.

```rust
use anthropic::{
    Client,
    types::messages::{MessageCreateParams, MessageParam, Model},
};

#[tokio::main]
async fn main() -> anthropic::Result<()> {
    let client = Client::from_env()?;
    let params = MessageCreateParams::builder()
        .model(Model::ClaudeOpus5_6)
        .max_tokens(1024)
        .messages([MessageParam::user("Hello, Claude")])
        .build();
    let message = client.messages().create(params).await?;
    println!("{}", message.text());
    Ok(())
}
```